Assembled, a support operations platform that uses Claude, focuses on what co-founder John Wang calls "Tier 2+ complexity issues," meaning issues that require analysis, actions and empathy. In Anthropic's case study of the company, Wang contrasted this with deflecting low-value, low-complexity work. He said some Tier 2+ issues can be automated end-to-end, while others involve giving human agents AI assistance. In his view, many new players oversimplify support by adding AI agents and assuming that will solve everything.